**The path `/information_barriers/policies/{policyId}`**

`/information_barriers/policies/{policyId}` addresses one Information Barrier policy in the Zoom Accounts API. Three methods act on it. `GET` retrieves the policy by ID (`InformationBarriersGet`), `PATCH` updates it (`InformationBarriersUpdate`), and `DELETE` removes it (`InformationBarriersDelete`).

```http
GET /information_barriers/policies/{policyId}
PATCH /information_barriers/policies/{policyId}
DELETE /information_barriers/policies/{policyId}
```

The Accounts reference file in the Zoom plugin's rest-api skill, in Anthropic's knowledge-work-plugins repository, lists these under the Information Barriers tag.